**I'm not an admin on our Claude Platform on AWS org. Does that block me from accepting?**

*Linked setup: two Claude API organizations where I'm admin, plus one on Claude Platform on AWS where I'm not. I assumed I'd need admin on all three.*

It doesn't block you. The person who accepts the Platform Zero Data Retention terms has to be an admin of each linked organization, with an exception for those on Claude Platform on AWS, Claude Models on Google Cloud (Anthropic managed), or Microsoft Foundry. Your AWS organization falls under the exception, and you hold admin on the other two. Accept once, in one of the Claude API organizations, under **Programs** in the Verification Portal. The acceptance covers only linked organizations that are set to **Customer use** and aren't HIPAA-ready.